Devon manages engineering operations and has just approved automated vulnerability scanning for six product teams. He worries that a busy week of commits could run up costs unnoticed, and he has been messaging each team lead to ask what their scanning has cost so far.

Claude Security, in beta for Claude Enterprise plans and charged at direct token cost, offers one control and one report for this. To cap spending, Devon's organization can set a separate spend limit for Claude Security. To track spending, he opens Usage in a project's settings, which shows that project's cost for the month to date and per day.

The month-to-date figure answers the question he has been asking team leads, and the daily figures show when the cost arose. Usage includes scans, writing a threat model, the project chat, and checking fixes.